Modern Web Guidance, a plugin for coding agents, runs entirely offline with no external API calls, according to its Claude marketplace listing. The same listing mentions anonymous telemetry and states that it can be disabled. The setting that turns the telemetry off is `DISABLE_TELEMETRY` with the value `1`:

```
DISABLE_TELEMETRY=1
```